A single point of control over both pipeline artifacts and the tools an agent may use is one outcome described in a Claude plugin marketplace listing from JFrog. On the tool side, that control comes from the JFrog AI Catalog, which applies centralized allow and block policies to all agent activity and governs the agent's MCP tools. The listing attributes this arrangement to the JFrog plugin for Claude Code.